**Which hooks does Remember add to Claude Code? I want to know what triggers it.**

Remember installs two hooks in Claude Code: `SessionStart` and `PostToolUse`. Both run automatically in the background. These hooks are how the plugin, which gives Claude Code continuous memory across sessions, saves and restores your work. Once the plugin is installed, sessions are saved and restored through them with no manual intervention. You don't need to launch anything to record a session or to bring memory back; the separate `/remember` slash command is there for creating a handoff document when you want one.